**Memo to a new teammate: why our Claude API client has no key**

You will notice that our service creates its Anthropic SDK client without passing any constructor arguments. We authenticate with Workload Identity Federation (WIF): the SDK takes a JWT from our identity provider, builds a `POST /v1/oauth/token` request from environment variables, and receives a short-lived Anthropic token.

Three things must all be set for that direct path to switch on: `ANTHROPIC_FEDERATION_RULE_ID`, `ANTHROPIC_ORGANIZATION_ID`, and either `ANTHROPIC_IDENTITY_TOKEN_FILE` or `ANTHROPIC_IDENTITY_TOKEN`. The SDK reads `ANTHROPIC_WORKSPACE_ID` too, but activation does not depend on it.

We use the file variable, pointed at `/var/run/secrets/anthropic.com/token`. Our JWT is a projected token that rotates on disk, and the SDK rereads the path on every exchange, so it always submits the current one. If we moved to a platform that injects the JWT as an environment variable, we would put the literal string in `ANTHROPIC_IDENTITY_TOKEN`.

Before you edit the deployment, learn the order in which the SDK searches. It stops at the first source that yields a credential:

1. A constructor argument (API key, access token or credentials).
2. `ANTHROPIC_API_KEY` or `ANTHROPIC_AUTH_TOKEN`.
3. `ANTHROPIC_PROFILE`, the name of a configuration file to load.
4. The federation environment variables.
5. The active profile.

Our setup sits in fourth place. A key passed in code beats every variable and profile, so please do not add one while debugging. Either variable in second place overrides federation entirely, which is why we unset both when we migrated from API keys and why they need to stay unset.